**Which providers give self-hosted agents both web tools**

Agents that need to both search the web and fetch pages on a self-hosted Claude Managed Agents server have three inference provider options: `anthropic` (the Claude API), `foundry`, or `gateway` (your own model gateway) set to the `anthropic-messages` format. With web tools turned on, these three offer `web_search` and `web_fetch` together. On `vertex`, searching works through `web_search`, but `web_fetch` is unavailable. A server on `bedrock` gets neither of the two, and the same holds for a gateway in any other format.